**Q: I assumed that MCP elicitation forms work the same in Claude Code, Claude Desktop and claude.ai. Is that safe to rely on?**

No. Elicitation, the MCP feature that lets a server ask the user for form input during a tool call, has host support that the elicitation reference in the `build-mcp-server` skill (part of Anthropic's `mcp-server-dev` plugin) describes as very recent. Of the three hosts it lists, only Claude Code is marked as supporting it, since v2.1.76, in both `form` and `url` modes. Claude Desktop is listed as "Unconfirmed — likely not yet or very recent", and claude.ai as "Unknown". The same reference tells server authors to check the client's capability first and to have a fallback.